A construction coordinator named Marcus has a program that produces site drawings every evening. He wants those drawings to reach his crew in Zoom Team Chat, and he wants to remove a drawing once it is superseded.

Four operations make up the Chat Files tag of the Zoom Team Chat API, according to the `team-chat.md` inventory in the Zoom plugin for Claude. The paths sit under `https://api.zoom.us/v2`.

```
POST   /chat/users/{userId}/files            uploadAChatFile
POST   /chat/users/{userId}/messages/files   sendChatFile
GET    /chat/files/{fileId}                  getFileInfo
DELETE /chat/files/{fileId}                  deleteChatFile
```

Uploading a chat file and sending a chat file are separate operations, and both paths carry a `userId`. Getting file info and deleting a file share one path keyed by `fileId`, and the HTTP method selects the action. Before Marcus writes code, he looks up the exact scopes on each operation's Zoom API Hub page.